A freelance operations consultant is reviewing how a client's growth reports get built and wants to find where the status cutoffs and report layout are defined.

The growth-pulse skill in Anthropic's Small Business plugin (anthropics/knowledge-work-plugins) keeps these details in four reference files:

- `reference/data_sources.md` maps connectors to metrics, with fallbacks.
- `reference/thresholds.md` holds the status cutoffs for each of the five views: channel trend, funnel conversion, campaign return, product performance and customer sentiment.
- `reference/output_template.md` gives the exact output structure.
- `reference/gotchas.md` describes the failure modes that produce confidently wrong growth advice.

For the cutoffs the consultant opens `reference/thresholds.md`, and for the structure `reference/output_template.md`.